Email notifications for Claude API telemetry destinations go to an organization's admins. A destination is an OTLP endpoint to which the API sends OpenTelemetry spans. Admins can get an email when someone adds a destination or changes where or what it sends. They can also get one when a destination's deliveries keep failing or when the API disables the destination.